**Annotated example: reading one set of Claude API rate limit headers line by line**

The values below are invented for illustration. They represent a Claude API response to which no workspace limit applies.

```
anthropic-ratelimit-requests-limit: 1000
anthropic-ratelimit-requests-remaining: 940
anthropic-ratelimit-requests-reset: 2026-03-02T09:15:04Z
anthropic-ratelimit-input-tokens-limit: 2000000
anthropic-ratelimit-input-tokens-remaining: 1180000
anthropic-ratelimit-input-tokens-reset: 2026-03-02T09:15:25Z
anthropic-ratelimit-output-tokens-remaining: 310000
anthropic-ratelimit-tokens-remaining: 1490000
```

**Lines 1 to 3 count requests.** At most 1,000 are permitted within any rate limit period, 940 more can be sent before rate limiting starts, and the request limit is fully replenished at the RFC 3339 time shown.

**Lines 4 to 6 count input tokens.** The ceiling for a period is 2,000,000. The remaining figure is rounded to the nearest thousand, so 1,180,000 is approximate. The reset value again marks full replenishment in RFC 3339 format.

**The last line is a sum here.** With no workspace limit in play, the `anthropic-ratelimit-tokens-*` headers report total tokens remaining, meaning input plus output: 1,180,000 + 310,000 = 1,490,000. This family also includes `anthropic-ratelimit-tokens-limit` and an RFC 3339 `anthropic-ratelimit-tokens-reset`, and its remaining value is likewise rounded to the nearest thousand.

**The sum does not always hold.** The `anthropic-ratelimit-tokens-*` headers track whichever limit in effect is most restrictive. Had the caller gone over a workspace's per-minute token limit, they would carry that workspace's values.

**One more header identifies the workspace.** `anthropic-workspace-id` contains the ID of the workspace that the API key or access token resolved to, which is the workspace the request counted against.